**`forceLoginOrgUUID`: enforcement depends on the file**

`forceLoginOrgUUID` is a Claude Code setting that is allowed in any settings file: user, project, local, or managed. Its effect depends on where it sits. In a managed source, meaning settings the organization deploys, it requires claude.ai account logins to belong to an Anthropic organization that the administrator lists. In a file that isn't a managed source, Claude Code makes no check of the login's organization, and a single UUID just pre-selects that organization during login.